Recurring tasks are the sweet spot for Claude Cowork because they can be scheduled to run before the user is even at the desk, although one-offs are fine too. A suitable task also yields a deliverable (a doc, deck, spreadsheet or CSV) and takes in more than one thing: multiple files, an entire folder, or a file together with connectors. A single input can probably be left to chat, but experimenting is still advised. These points belong to the Claude Cowork checklist written by Anthropic's Austin Lau.